**Q: I'm drafting my first MCP extension spec. What are the formal must-haves?**

A Model Context Protocol extension has three requirements to meet:

1. **Wording.** The specification has to use RFC 2119 language, meaning the keywords MUST, SHOULD and MAY.
2. **A group behind it.** The extension needs an associated working group or interest group.
3. **A named maintainer.** The repository's `MAINTAINERS.md` file must list at least one Extension Maintainer.

That third item has practical weight, because Extension Maintainers are the people who approve changes to the extension, apart from stage changes, which a Core Maintainer approves. If your draft states its requirements only in informal prose, rewrite them with the RFC 2119 keywords.